An `ant` command typed in an ordinary terminal can run with admin rights over your Claude organization even though the admin sign-in happened in a different shell. The cause is that the active profile, the stored sign-in picked up when no profile is named, applies across your shells. This lasts until you reactivate the earlier profile, and it affects any client that uses the active one. The sign-in that triggers it is `ant auth login --profile admin --admin`.